Workers, the processes that poll a Claude Managed Agents environment for work, can be reused when you move to a self-hosted Claude Managed Agents server. If you already run self-hosted sandboxes with the hosted service, the same workers can serve your server. They need reconfiguring first, so that they point at your server.